"Fable", "mythos", "opus", "sonnet" and "haiku" are the five Claude family names, and each one resolves to exactly one Claude API model ID when no version number is given:

- "fable": `claude-fable-5-2`
- "mythos": `claude-mythos-5-2`, for verified organizations only; any other organization uses `claude-fable-5-2`
- "opus": `claude-opus-5-6`
- "sonnet": `claude-sonnet-5-6`
- "haiku": `claude-haiku-5-5`

The version numbers differ from family to family, so these IDs cannot be derived from one another. A guessed or constructed ID that is incorrect causes an API error.